`revoke-key` and `mint-key` are `cma-server-admin` commands for environment keys, which workers authenticate with in self-hosted Claude Managed Agents. `revoke-key` revokes the key whose ID you pass as `-key-id`. `mint-key` creates a new key for workers in the environment named by `-env`. Both receive the API key through a pipe, with `-key-file -`.

```bash
echo "$ANTHROPIC_API_KEY" | ./cma-server-admin revoke-key \
  -base-url http://127.0.0.1:8400 -env env_01595EKxaaTTGwwY3kyXdtbs \
  -key-id etok_01AbCdEfGhIjKlMnOpQrStUv -key-file -

echo "$ANTHROPIC_API_KEY" | ./cma-server-admin mint-key \
  -base-url http://127.0.0.1:8400 -env env_01595EKxaaTTGwwY3kyXdtbs -key-file -
```